Whether Claude Code validates a file as a plugin marketplace or as a plugin manifest depends on its name, and `marketplace.json` is the name that gets marketplace treatment. You can start the check by pointing at that file directly, or by pointing at the marketplace root, the folder that holds `.claude-plugin/`. Either location goes in the path argument of `claude plugin validate`:

```bash
claude plugin validate ./your-marketplace
```